**Hoping to spot-check ordinary traffic**

A product manager at a fitness-coaching app learned that the team's review script can fetch a stored request and response by message ID. She asked the developer to reuse it for sampling everyday coaching chats for quality.

The script can't do that. It reads messages through the Safety Cases API (beta, part of the Compliance API), which exists for investigating Safety Cases, the notices in which Anthropic lists flagged messages. On Claude Platform, an access token can read a message only if one of the organization's Safety Cases lists it. On Claude Platform on AWS and Claude Models on Google Cloud (Anthropic managed), the same limit covers every read. The IDs that the script should fetch are the ones a Safety Case lists in `transcripts`, and chats that no case lists are out of its reach.